Spreadsheet macros can take a hundred messages to untangle, so a finance team's formula helper on `claude-fable-5-1` condenses old messages with a script the developer wrote. She wants Claude's reasoning from the newest exchanges to remain usable afterwards, and she suspects any summary would ruin it.

Who writes the summary decides the outcome. Models with preserved thinking run a prefix check, which compares earlier thinking blocks with the conversation that produced them. A summary replaces part of that conversation. When the Claude API wrote the summary through compaction (beta, header `compact-2026-09-04`), the prefix check accepts the swap, and the thinking in turns kept after the compaction block can stay valid. After a summary from her own script, that thinking fails the check.

She should let the API write it, run compaction on a preserved-thinking model, send kept turns unchanged directly after the block, and leave `system` and `tools` alone.